Treat zero data retention (ZDR) for your customers as off on a cloud platform while you have no confirmation. Access there might have to be set up first, so get in touch before you accept the terms, whichever cloud platform you use for Claude. For an organization on Claude Models on Google Cloud (Anthropic managed) or Claude Platform on AWS, open the Verification Portal from the Claude Console. Both the early contact and the final confirmation involve the same party: your Anthropic account team.